The header `anthropic-beta: ce-connectors-2026-09-16` is required on every call to List Connector Request Requesters, the Claude API endpoint that lists which members asked for a directory connector. The endpoint belongs to the Connectors API, which is in beta for Claude Enterprise organizations only and unavailable where HIPAA readiness is enabled. Leaving the header off yields a `404`, exactly as if the endpoint did not exist. In curl the header is passed like this:

```bash
-H 'anthropic-beta: ce-connectors-2026-09-16'
```